# Checklist: moving a Claude Managed Agents workload to another platform

A travel startup runs an itinerary-research agent on Claude Managed Agents and is comparing places to run it. Before reusing its current cost forecast, the team works through these checks.

- [ ] **Split the forecast in two.** Managed Agents is billed on tokens and on session runtime, so each needs its own line. Anthropic's listed runtime rate is $0.08 USD per session-hour, counted while the session's status is `running`.
- [ ] **Add a line for searches.** Web search triggered inside a session incurs the standard $10 USD per 1,000 searches, the same fee as on the Claude API, with standard token costs for the content that the searches generate. A search that fails with an error isn't billed.
- [ ] **Target is Claude Platform on AWS?** Expect the session's token charges and runtime charges to be converted to Claude Consumption Units, a billing unit, at the standard rate.
- [ ] **Target is Claude Models on Google Cloud (Anthropic managed)?** Usage there is likewise billed in Claude Consumption Units.
- [ ] **Target is Amazon Bedrock?** Set the existing rates aside. AWS bills Managed Agents usage on Bedrock, and the Managed Agents rates that Anthropic publishes do not apply.
- [ ] **Target is self-hosted Claude Managed Agents?** Contact your Anthropic account team for pricing before filling in any numbers.

One mix-up is worth guarding against. Claude Platform on AWS and Amazon Bedrock both involve AWS, but they are separate offerings with separate billing treatment for Managed Agents. A ticket that says only "move to AWS" should be sent back until it names one of the two.